An app built on the Zoom Meeting SDK for Windows needs somewhere to keep its JWT token and the details of the meeting it joins. The Zoom plugin's `zoom-meeting-sdk-windows` skill stores the token under `sdk_jwt`, the meeting's number under `meeting_number` and its passcode under `passcode`, with a fourth key, `zak`, left empty in the example. Values such as `"YOUR_JWT_TOKEN"`, `"1234567890"` and `"password123"` are only placeholders. The file the developer creates for these four keys is named `config.json`.